Keep only the messages sent with this customer's user profile: that is the rule a platform applies before sharing review material under Enterprise Frontier Safeguards (EFS). Consider a case that names customer A's profile and lists messages of both customer A and customer B. Passing it along unedited would put B's messages in front of A, so the platform drops them first. The rule exists because a Safety Case naming one customer can include other customers' messages.